**Making the model the only variable**

When the goal is to find out which Claude model does your task best, only the model should differ between runs. Keep the prompt text identical for every candidate, and give each candidate exactly the same inputs and expected answers. Then swap nothing but the model. This is step two, "score each model on the same cases," of the five-step method that Claude Academy teaches for picking a Claude model with an eval.